**Q: I've made all the auto mode changes on my test runner. If the check shows server-side checks are on, does that prove everything's configured?**

Not quite. To finish the auto mode update on a Claude Code self-hosted runner, restart it when it's idle and confirm that server-side checks are on. That test won't tell you whether you forgot to copy connection settings (Amazon Bedrock, Google Cloud, proxy, or certificates) from your repositories to the runner, so review those separately.

If the runner logs `Claude Code started without`, follow the advice in that message. For on-demand runners, don't restart; start a new session on a newly started runner instead. Update before February 16, 2027. Self-hosted environments are in public beta on Team and Enterprise plans.